**Is Spara something I can use with Claude, and where would I find it?**

Yes. Spara is listed in the plugins section of the Claude Marketplace, at claude.com/marketplace/plugins/spara. The listing carries the tagline "Build the agents that run your GTM," where GTM stands for go-to-market, and it has an "Add to Claude" option that opens in a new tab. On that page Spara describes itself as "the platform for agent-led growth" and names the tools that its plugin includes, such as `list_agents`, `list_leads` and `create_channel`.